The `.env` file holds the SMTP password when self-hosted Claude Managed Agents runs on Docker Compose. Add the `CMA_MAIL__PASSWORD` variable with its value in single quotes:

```text
CMA_MAIL__PASSWORD='your-password'
```

A single quote inside the password is written as `\'`. Two backslash positions are not allowed in the password itself: at the end, and right before a single quote.